Every time a contributor opens a merge request, open-source maintainer Omar stashes his own edits, checks out their change, tests it, and switches back. He wants Claude to examine the change without disturbing his working folder.

Claude Code can start in a git worktree, a separate checkout, built from that change. The `--worktree` flag accepts three kinds of reference: a number prefixed with `#`, a GitHub pull request URL, or a GitLab merge request URL. For merge request 123 on his GitLab project:

```bash
claude --worktree "https://gitlab.com/group/repo/-/merge_requests/123"
```

Claude Code fetches the head commit of that change from `origin` and creates the worktree at `.claude/worktrees/pr-<number>`, here `.claude/worktrees/pr-123`. The short form `claude --worktree "#123"` also works, and the quotes keep the shell from reading `#` as a comment. Omar's own edits stay untouched in the main checkout while Claude works in the new folder.